**GitLab connector for Claude Tag**

The GitLab connector is the Claude Tag integration that gives Claude access to GitLab. Once it is connected, Claude can read and search projects, manage issues, comment on merge requests, and check pipeline status. Every one of these actions goes through the GitLab REST API, and the connector does not authenticate git operations. It holds a single access token, which an admin pastes in when adding GitLab on the Claude's connectors tab.